Ibrahim is building an agent runner that opens repositories people have cloned. He considers letting each repository include a settings file that says whether sandboxed commands may reach local servers on Windows.

For an application embedding the Anthropic Sandbox Runtime (srt) library, that is the wrong place to read it from. `network.allowLocalBinding` decides what sandboxed code can reach, so the embedder should take it only from somewhere the machine's user or administrator controls, never from a project's own files. The same rule covers the decision to run `windows-install` with `--allow-loopback`.

The library cannot enforce this, because it cannot tell where its configuration came from. Keeping the value out of a project's hands is the embedder's duty, so Ibrahim's runner has to ignore that key in repository files itself.